A student writing her first C++ video bot can make it join a call, but the program has no way of telling her when it got in, when it left, when someone arrived or when something failed. In the Zoom Video SDK for Linux, as the Zoom plugin's video-sdk/linux skill (anthropics/knowledge-work-plugins) shows, these events arrive through a delegate: a class derived from `IZoomVideoSDKDelegate` whose callbacks the SDK invokes. The callbacks include `onSessionJoin()`, `onSessionLeave()`, `onError` and `onUserJoin`. She registers an instance with `addListener`.

```cpp
class MyDelegate : public IZoomVideoSDKDelegate {
public:
    virtual void onSessionJoin() override { printf("Joined session!\n"); }
    virtual void onSessionLeave() override { printf("Left session\n"); }
    virtual void onError(ZoomVideoSDKErrors errorCode, int detailErrorCode) override {
        printf("Error: %d, Detail: %d\n", errorCode, detailErrorCode);
    }
};

video_sdk_obj->addListener(new MyDelegate());
```

This excerpt is partial. The skill warns that every pure virtual method of the interface must be implemented.